**`BetaOrganizationRole`**

`BetaOrganizationRole` is the type of the `role` field on each user returned by the Claude API's beta List Users endpoint, `GET /v1/organizations/users`. It states the user's organization role and takes one of nine string values: `admin`, `billing`, `claude_code_user`, `developer`, `managed`, `membership_admin`, `owner`, `primary_owner` or `user`. The `roles[]` filter on the same endpoint accepts only a subset of these, depending on the organization type.